The data residency multiplier is the 1.1x price factor for US-only inference on Claude 4.6 and later models, and whether it applies depends on the platform. It applies on the first-party Claude API, on Claude Platform on AWS, and on Claude Models on Google Cloud (Anthropic managed). Amazon Bedrock and Claude Models on Google Cloud (Google managed) are partner-operated platforms with independent regional pricing, so their own price lists are the place to look.